CMEK setup on Claude Platform, where CMEK means customer-managed encryption keys, should be preceded by a team review of the features that it turns off or changes. Anthropic's list of those features is not exhaustive. A second caution applies to early-stage features: a beta or research preview feature that the Claude Platform CMEK coverage documentation doesn't name might not be covered by the customer's key.